# Why the choice of advisor narrows for the top Claude executors

A request that uses Claude's advisor tool involves two models. The executor generates most of the tokens, and the advisor reads the conversation and returns a plan or course correction. The tool is in beta on the Claude API, Claude Platform on AWS and Claude Models on Google Cloud (Anthropic managed).

One principle shapes the pairings: in general, an advisor has to match or exceed two benchmarks of capability, the executor's own and that of Claude Sonnet 4.6. The principle is a guide, and each executor has its own exact list. Three lists show how quickly the choice shrinks.

A Claude Opus 5.6 executor, built for long-running agentic coding and knowledge work, can draw on nine advisors. Three are Opus models: `claude-opus-5-6`, `claude-opus-5-5` and `claude-opus-5`. The other six are `claude-mythos-5-2`, `claude-fable-5-2`, `claude-mythos-5-1`, `claude-fable-5-1`, `claude-mythos-5` and `claude-fable-5`.

With Claude Fable 5.1 or Claude Mythos 5.1 executing, four remain: `claude-mythos-5-2`, `claude-fable-5-2`, `claude-mythos-5-1` and `claude-fable-5-1`. The Opus, Sonnet and Haiku families are all excluded.

Claude Fable 5.2 and Claude Mythos 5.2, intended for demanding reasoning and long-horizon agentic work, leave two: `claude-mythos-5-2` and `claude-fable-5-2`.

Those two models hold a special position in both directions. As executors they take advice from no other model. As advisors they appear in the accepted list of every executor that the advisor tool's compatibility list covers.